**Q: I'm building a Qt desktop app on Linux with the Zoom Video SDK. How do I get incoming video frames onto a widget without touching the UI from the SDK callback?**

Use Qt signals and slots. The architecture guide for the Video SDK on Linux, part of the partner-built Zoom plugin in anthropics/knowledge-work-plugins, shows a class that inherits both `QWidget` and `IZoomVideoSDKRawDataPipeDelegate`, the interface that receives raw frames. The callback converts each YUV frame to a `QImage` and emits a signal, which the guide describes as thread-safe. A connected slot then updates the UI on the main thread.

```cpp
class QtVideoRenderer : public QWidget, public IZoomVideoSDKRawDataPipeDelegate {
    Q_OBJECT
signals:
    void frameReceived(QImage frame);

public:
    void onRawDataFrameReceived(YUVRawDataI420* data) override {
        QImage img = ConvertYUVToRGB(data);
        emit frameReceived(img);
    }
};

connect(renderer, &QtVideoRenderer::frameReceived,
        this, [this](QImage img) {
    videoLabel->setPixmap(QPixmap::fromImage(img));
});
```